Which permission lets an integration enumerate the sessions that an organization's users have run in Claude apps and agents, then download each transcript? In Anthropic's Compliance API, both steps use the scope that also retrieves claude.ai chats, files, and projects: `read:compliance_user_data`, on a Compliance Access Key (`sk-ant-api01-...`). Cowork and Claude Code sessions are among those covered. One limit applies to Claude Enterprise organizations: local session transcript content isn't captured during any period when the Compliance API is off, so no key can fetch it afterward.